**Administrator's memo: behavior that shifted with Claude Code 2.1.273**

This memo covers four items from the Claude Code 2.1.273 release of September 15, 2026 that could generate questions for organization admins.

**A setting moved.** In Claude Code on the web, the admin setting "Share cloud sessions" left the Claude Code page and was placed under Data and privacy. The move also widened who could handle it, because Data and privacy admins became able to manage the setting. Internal instructions that sent people to the Claude Code page for it went out of date with this release.

**Claude Tag began watching channels unprompted.** Previously Claude watched a related channel only when asked. After this release it started watching related public channels on its own, for example an incident channel that a conversation depended on. The change as announced applied to public channels.

**Some Bash commands prompted where they had been denied.** A change in 2.1.268 had checked Read and Edit deny rules against Bash lines the permission checker can't analyze, with `eval` and `env -C` as examples. That change was reverted in 2.1.273. Users running something like `time -p make build` saw a permission prompt again and were no longer refused outright.

**Cloud-session failures became easier to route.** GitHub errors caused by an IP allow list, a suspended app installation or SAML single sign-on displayed that cause, replacing a generic install hint. Separately, when a cloud session couldn't be created because the user's Claude login had expired or been revoked, the error instructed the user to run `/login`.

When a report comes in, `claude --version` confirms which Claude Code version the user has installed.